**Which actions in the Claude Console commit an edit to a live Linked billing app? I want to brief our admins. Anthropic invoices us for API usage, and we buy no prepaid credits.**

Tell them about two actions, because your arrangement counts as invoiced billing:

- Clicking **Save changes** stores the edit.
- Uploading a logo, or removing one, stores that change when it happens.

Nothing comes after either action. The Console doesn't check domains, it doesn't ask anyone to confirm, and Anthropic doesn't review the change. This behavior is specific to invoiced billing. At other organizations, a new homepage or redirect URI on a live app leads to a domain check, and changes can go to review. Linked billing belongs to Claude Platform OAuth, which is in beta, so this behavior can change.